A training lead at a systems integrator in Seoul expects customers to ask two questions if her firm starts selling Anthropic's AI: how do we know your engineers are skilled, and who helps us when something breaks?

The reseller program for the Claude Partner Network addresses both. For skills, a partner's employees can build expertise with Claude and earn certification through Anthropic Partner Academy. Anthropic's stated reason is that certification gives customers confidence in a partner's ability to make Claude work for them.

For help with problems, the program has what Anthropic calls structured support: partners provide technical support to their customers, backed by Anthropic. If her firm becomes a reseller, its customers would get technical support from her colleagues, and Anthropic would stand behind that support.